**Q: A coworker says we're overpaying for our nightly Claude job, which loops over support tickets one call at a time. Is she right?**

She has a point if nobody is waiting on each individual answer. Claude Platform has batch processing, which takes many Messages API requests and handles them together as one batch. The price is half the standard price. The difference in behavior is that batch processing is asynchronous: the requests are processed as a group rather than answered one by one while your loop waits. That suits a nightly ticket job well. A live chat, where a person needs the reply right away, is the kind of work to keep on ordinary Messages API calls.